**I'm new to memory stores on Amazon Bedrock. The URL for getting a memory has two placeholders, and I'm not sure which ID goes where.**

The Retrieve a Memory endpoint of the Claude API on Amazon Bedrock takes two path parameters, both strings:

```
GET /anthropic/v1/memory_stores/{memory_store_id}/memories/{memory_id}
```

The first, `memory_store_id`, identifies the memory store that holds the memory, and its value looks like `memstore_...`. The second, `memory_id`, identifies the individual memory you want back, and its value looks like `mem_...`. The prefixes help you catch a swap: the `memstore_...` value follows `/memory_stores/`, and the `mem_...` value follows `/memories/`. A memory here means a text document stored at a path inside the store.